**Showing self and remote video in a window with the Zoom Video SDK for Windows**

Displaying your own preview and another participant's video takes identical steps; only the user object and the window handle differ. Fetch that user's canvas, subscribe it with the handle, aspect and resolution, and compare the result with `ZoomVideoSDKErrors_Success`. When the view is finished, pass the handle to `unSubscribeWithView`, as in `canvas->unSubscribeWithView(hwnd)`. This is the Canvas API, built around `IZoomVideoSDKCanvas`.

```cpp
// Self video preview
IZoomVideoSDKCanvas* canvas = myself->GetVideoCanvas();
canvas->subscribeWithView(selfVideoHwnd, aspect, resolution);

// Remote user video
IZoomVideoSDKCanvas* remoteCanvas = remoteUser->GetVideoCanvas();
remoteCanvas->subscribeWithView(remoteVideoHwnd, aspect, resolution);
```